**Reloading plugins outside the interactive Claude Code terminal**

*Question:* As far as I know, `/reload-plugins` is strictly an interactive terminal thing. So with the Agent SDK or the desktop app I'm stuck restarting?

*Answer:* That is out of date. With Claude Code v2.1.260 or later, `/reload-plugins`, which applies pending plugin changes without a restart, is also available in non-interactive mode (`-p`), in the Agent SDK, and in the desktop app.

Two limits apply in those places. First, the command runs only on input typed directly into the session. Second, it doesn't apply plugin MCP server changes, so if the pending change concerns a plugin's MCP server, reloading there won't pick it up.